`multiagent.advisor` in Claude Managed Agents (beta) and `advisor_20260301` on the Messages API are the two Claude Platform forms of the advisor, a model consulted for strategic guidance. They differ in configuration and in delivery. `advisor_20260301` is a server tool, and its advice comes back in `advisor_tool_result` blocks. `multiagent.advisor` is a member of the agent's `multiagent` block, and its advice reaches the session's primary thread through thread events.